**We call Claude through Claude Platform and have no AWS account at all. Does that rule out customer-owned storage for Enterprise Frontier Safeguards?**

No, S3 isn't the only choice. On Claude Platform, Enterprise Frontier Safeguards (in beta) accepts either an Amazon S3 bucket or a Google Cloud Storage bucket as customer-owned storage, meaning a bucket in your own cloud account. The sequence is the same for both: create the bucket, its key, and its roles, then connect them in the Claude Console. If you go with Google Cloud Storage, the roles are custom roles, and you also create grants to Anthropic's accounts, which give Anthropic access to the bucket.